Logs at a weather-data company show something odd: token requests for customers' Claude agents arrive at the staging login server, while the production one stays idle.

The cause is list order. In Claude Managed Agents, workload authorization grants (beta, by request) are signed JWTs that Anthropic delivers to a token endpoint in exchange for an access token. Anthropic discovers that endpoint through the metadata that MCP authorization defines. When the MCP server's protected resource metadata names several authorization servers, Anthropic picks the first entry.

Here someone had placed staging at the top of the list. The fix is to put the production authorization server first, and to confirm that its own metadata lists `urn:ietf:params:oauth:grant-type:jwt-bearer` in `grant_types_supported`.